New hires arrive every Monday at Sanjay's software company, and he keeps a sticky note reminding him to put each one in the right group of the Anthropic organization. He would rather have the Go onboarding service check who is already in the group and add whoever is missing.

The Anthropic Go SDK exposes the members of an RBAC (role-based access control) group at `/v1/organizations/rbac_groups/{rbac_group_id}/members`. `client.Organization.RBACGroups.Members.List` sends GET there and returns a `*pagination.PageCursor[anthropic.RBACGroupMember]` page. `client.Organization.RBACGroups.Members.Add` sends POST to the same path and returns one `*anthropic.RBACGroupMember`. Both take a context, the group ID as a string, and then their own params struct.

```go
// query is an anthropic.OrganizationRBACGroupMemberListParams
members, err := client.Organization.RBACGroups.Members.List(ctx, rbacGroupID, query)

// body is an anthropic.OrganizationRBACGroupMemberAddParams
member, err := client.Organization.RBACGroups.Members.Add(ctx, rbacGroupID, body)
```